Package name, error type, error message: those three parts, separated by colons, form the text Claude receives when a background test run raises an exception in Anthropic's Python async tool loop for the Messages API. The name is available because it was stored when the call started, for use if the call fails or is stopped. The `tool_result` block is marked `"status": "failed"`. The error object itself is read from the finished future with `future.exception()`.

```python
package = packages.pop(tool_use_id)
error = future.exception()
content = f"{package}: {type(error).__name__}: {error}"
```